**Troubleshooting: a JWT is rejected in a workload identity federation token exchange**

*Symptom.* A workload presents a JWT from an external OIDC provider to the Claude API's jwt-bearer exchange, and the exchange fails. The provider is registered as a federation issuer, the object that `POST /v1/organizations/federation_issuers` creates. Retrieve the issuer, decode the JWT and compare them on these points.

*The `iss` claim differs from `issuer_url`.* Anthropic matches incoming JWTs against the stored `issuer_url`, and the match has to be exact. Compare the two strings character by character.

*The token lives too long.* `max_jwt_lifetime_seconds` caps the spread between the `iat` (issued at) and `exp` (expiry) claims. The default is 3600 seconds, so an issuer created without this setting does not allow a token whose `exp` is two hours after its `iat`. The setting accepts values from 1 to 176400 seconds, which is 49 hours.

*A time claim is missing.* Assertions must carry both `iat` and `exp`. A JWT with no `iat` is rejected.

*The token was already used.* When `check_jti` is true, which is the default, the exchange enforces single use of the `jti` (JWT ID) claim as replay protection. A workload that caches one assertion and presents it again runs into this check. The check covers only assertions that carry a `jti`, so it cannot be the cause for a token without that claim, which is accepted with no single-use enforcement.

*The issuer is archived.* Look at `archived_at`. Once it holds a timestamp, every federation rule that references the issuer rejects token exchange.